**Memo to a budget owner: how to read the cost figures from our Claude eval**

You asked what the migrated app will cost on the Claude API. Our figures come from eval runs of several model and effort combinations, and four cautions apply before you put one in a forecast.

First, expect production to be cheaper than our readings by the cache rate. The runs were taken with a cold prompt cache. We could not assume one combination would reuse another's cache, because the cache is per-model and, on the Messages API, the top-level effort setting shapes the rendered prompt. Our choices are to warm each combination or to label its reading as cold.

Second, each measured session held a single effort level throughout. Switching partway would have let cache invalidation noise show up as a cost of the effort setting.

Third, ask which accounting a number uses. The API bills cached tokens by exact token counts from the cache breakpoints. An eval harness keeps its own ledger, which may count cache reads and writes differently, and one run can show materially different costs under the two. We check how the ledger prices both before quoting an absolute, and we state the basis beside every figure. Ratios between combinations on one basis deserve more trust than absolutes.

Fourth, ratios also move between draws. In one measured program, the top tier at low effort cost about 0.8× the mid tier at medium effort on one draw and about 1.5× on another, solving more cases each time; the mid-tier figure was itself a single draw. The mid tier missed the quality floor there as well, so that program shows overlapping cost bands and not a search that overlooked a cheaper option.